Attention's customers reported improvements in win rates of up to 40%. Anthropic's case study on Attention, a sales automation platform that uses Claude for reasoning, attributes the gain to outputs that sales teams trust enough to act on in live deals: coaching scores, CRM data and follow-up emails generated by Claude. The case study describes the mechanism in steps. Managers use a coaching score when it is reliable, reps improve and win rates rise. Reps send a follow-up email when it is well calibrated, and deals progress.